**Which endpoint redacts a memory version in Claude's Memory Stores beta?**

Use the Redact a Memory Version operation. In the Claude Memory Stores beta API, it is a POST request to the version's own path with `/redact` appended:

```
POST /v1/memory_stores/{memory_store_id}/memory_versions/{memory_version_id}/redact
```

Two identifiers fill in the path: `{memory_store_id}` names the memory store, and `{memory_version_id}` names the version to redact. A memory's own ID is not part of the path, since memory versions are addressed directly under the store. Redact is one of three memory version operations, and the other two, listing versions and retrieving a version, use GET.